**Preparing a terminal for a customized Compose stack**

Some self-hosted Claude Managed Agents stacks go beyond the default Docker Compose layout, with additional Compose files or a project name of their own. The terminal that runs Compose commands has to know about both. Name every file, not forgetting `docker-compose.yml` or a `docker-compose.override.yml` if one exists, in `COMPOSE_FILE`. A stack with an egress file, for instance, runs `export COMPOSE_FILE=docker-compose.yml:docker-compose.egress.yml`. A custom project name gets exported as `COMPOSE_PROJECT_NAME`.